**Flipped the switch, but links still go through**

Rafael administers the Claude organization for a sports statistics site. He wants scripts to stop handing Claude links to scorecards, and he has been grepping repositories to catch offenders. A colleague points him to a switch instead. Ten minutes after he uses it, a test with a link still succeeds.

The switch is **Allow images and PDFs by URL**, on the **Capabilities** page of the Claude Console (https://platform.claude.com/settings/capabilities). It starts out on, and an organization admin can turn it off. A change can take up to an hour to apply, so Rafael should retest after that hour has passed.

Its reach is limited to three platforms: the Claude API, Claude Platform on AWS, and Claude Models on Google Cloud (Anthropic managed). The site's side project on Microsoft Foundry has no such setting.